Two engineers at a mapping company share the job of publishing one MCP server. Dele published an elliptic-curve P-384 key on the domain. Sofia signs in with an Ed25519 key from an earlier experiment, and her login is rejected. She assumes any valid key type will do.

It will not. In domain-based authentication for the official MCP Registry (currently in preview), `mcp-publisher login dns` or `login http` signs a timestamp, and the Registry checks it against the published proof record (`v=MCPv1; k=...; p=...`). An Ed25519 signature checked against an `ecdsap384` record fails verification. The reverse fails too: an `ecdsap384` signature against an `ed25519` record.

Sofia should compare the `Expected proof record:` line her login prints with what is published, checking both `k=` and `p=`. She then either logs in with the matching private key and `--algorithm` value, or publishes a record for her own key.